**Q: Why does everyone point the `ant` worker at `/workspace` on Linux, and does the process exit after one session?**

`/workspace` is where Anthropic's cloud sandboxes keep skills and repositories, so it's the directory to use for a Claude Managed Agents (beta) self-hosted worker on Linux. The process doesn't exit after a session. It is an always-on worker that polls until you stop it. On the Claude API, export the two variables it reads, create the directory, and start it:

```bash
export ANTHROPIC_ENVIRONMENT_KEY="sk-ant-oat01-..."
export ANTHROPIC_ENVIRONMENT_ID="env_..."
sudo mkdir -p /workspace && sudo chown "$USER" /workspace
ant beta:worker poll --workdir /workspace
```

The environment key authenticates the worker to its queue. Drop the `--workdir` flag and the worker falls back to the current directory.